**Why won't my `conversation_reset` check compile?**

*On an older install of the TypeScript Agent SDK with `skipLibCheck` disabled, narrowing on `type === "conversation_reset"` fails to typecheck. Is my code wrong?*

If your install predates Claude Code v2.1.203, the published typings are the cause. Before that version, the `SDKMessage` type referenced `SDKConversationResetMessage` without declaring it, and narrowing on `type === "conversation_reset"` failed to typecheck whenever `skipLibCheck` was disabled. The typings declare `SDKConversationResetMessage` in Claude Code v2.1.203 and later. Because the SDK's patch number tracks the Claude Code version it bundles, upgrade `@anthropic-ai/claude-agent-sdk` to v0.3.203 or later to get the declaration.